Emergency service locations in Zoom Phone can be added, listed and fetched through dedicated APIs, and user location data has its own calls: List real time location for users, List detectable personal location users and List users permission for location sharing. List default emergency address users belongs to the same area. In the partner-built Zoom plugin of Anthropic's knowledge-work-plugins repository, these APIs appear under `phone:master`, the classic Zoom OAuth scope for sub accounts' phone information.